Ten skills cover a range of healthcare tasks within a single plugin. Extraction is handled by clinical-note-extract and doc-extract, medical coding by icd10-cm and procedure-coding, and FHIR work by fhir and fhir-developer. The remaining four are clinical-trial-protocol, contracts, fraud-detection and prior-auth. Together these make up the skill set of Claude for Healthcare, the plugin in Anthropic's anthropics/healthcare GitHub repository.